Before reusing a shared refusal fallback setup in C#, check it against two rules that apply to one Sonnet model. Where a beta request lists its own fallback models (server-side, documented only for the Claude API and Claude Models on Google Cloud (Anthropic managed)), the sole permitted name is `claude-sonnet-5`. Where fallback runs through `BetaRefusalFallbackHandler` on the Anthropic C# SDK client, as on other platforms, requests sending `between_tools` are excluded. Both rules belong to `claude-sonnet-5-5`.